**I added a hook to my Claude Code plugin, but I honestly can't tell if it ever fires. How do people test these?**

There are three steps: turn on debug logging, cause the event that the hook matches, and then read the debug log.

The middle step depends on which event your hook is configured for, because you need that event to actually happen in the session. For a `PostToolUse` hook, for example, you can ask Claude to edit a file, and the edit triggers it. Enable debug logging before you trigger the event, then open the log afterward. In a plugin, hook configuration lives in `hooks/hooks.json` under the plugin's root directory.